`status` on a `tool_result` block reports a tool call's state to the Claude Messages API under async tools (Claude Opus 4.8 and newer). It takes one of three values:

| Value | State of the call |
| --- | --- |
| `running` | Not finished, and open to more results |
| `completed` | Ended |
| `failed` | Ended with an error |

Only `running` makes a call async. A block that has `status` can't also have `is_error`, and batch processing doesn't allow the field at all.